An escalated customer should be told who is accountable for resolving the problem and be given a clear plan of action with a timeline. The message recognizes how severe the situation is and how frustrated the customer is, and it owns the problem without excuses or deflection. A meeting or call is offered only where the severity makes it appropriate. Anthropic's customer-support plugin sets out these steps in its reply-drafting skill, `/draft-response`.